**We're just starting to look at a new country. If I run `/employment-legal:expansion-update` for it and there's no tracker yet, it'll create one for me, won't it?**

No. The `expansion-update` skill in the employment-legal plugin of Anthropic's claude-for-legal repository works on an existing tracker, the YAML file that holds the status of a country's expansion project. When that file doesn't exist, the skill tells Claude to say so and point you to a different command. The prescribed reply is: "No expansion tracker found for [country]. Run `/employment-legal:expansion-kickoff [country]` to start one."

For a new country, then, the starting command is this one:

```
/employment-legal:expansion-kickoff [country]
```

Once that tracker exists and work has moved on it, `expansion-update` is the skill that brings it current.